**Q: After we move someone off ZDR, what happens to the eligibility mark on their user profile? Keep or delete?**

That depends on why you stopped zero data retention (ZDR). ZDR and Enterprise Frontier Safeguards (EFS) share one mark, so removing it affects both.

If `programs.efs.status` is `rejected`, remove the mark and handle them as a customer without EFS: an unmarked user profile, with requests going through your workspace without EFS.

If the status is `active` but the `data_retention_exemption` feature stayed `inactive` for more than a few minutes, keep the mark. Removing it would end the customer's EFS approval.

In both cases, their requests for models under your ZDR terms move to 30-day retention.